**Q: For TRES Finance's `financialIssue` query I assume I pass `severity: "HIGH"` and add a `type` filter to get only the missing fiat issues. Correct?**

Neither part is correct. Filter values for `financialIssue` must be lowercase because the API uses DB-stored values, so `severity` takes `"high"`, `"medium"` or `"low"`:

```json
{"limit": 50, "offset": 0, "severity": "high"}
```

As for `type`, the tres-cost-basis skill in the TRES Finance plugin for Claude Code says not to filter by it directly in the query. That filter uses internal DB values that may not match the display names. The skill's approach is to fetch all issues and then filter or group them by type when presenting the results.